A small wine importer wants a chat feature that tells restaurant buyers about recent harvest reports. The owner asks her developer what each online lookup will cost, and whether a query that returns ten articles costs more than one that returns two.

Claude's web search tool, which lets Claude look up current web content during a request, has a flat fee on the Claude API: $10 USD per 1,000 searches. One search is one use, however many results it brings back, so ten articles and two articles carry the same search fee. If a search fails with an error, that search is not billed.

For planning, 4,000 successful searches in a month come to $40 in search fees. Token usage is charged separately, and content produced by the searches is billed at standard token costs on top of that figure.